**Can I still cap thinking with `budget_tokens` on Claude Opus 5.6?**

*I've always set a token budget for thinking on Opus 4.5, so I assumed it works on every Opus model. Opus 5.6 is refusing my Messages API request.*

That assumption no longer holds. Thinking budgets, as used on Claude Opus 4.6, Claude Opus 4.5 and Claude Opus 4.1, are rejected by Claude Opus 5.6 (`claude-opus-5-6`). Sending `thinking: {"type": "enabled", "budget_tokens": N}` produces a 400 error with this message:

```text
"thinking.type.enabled" is not supported for this model. Use "thinking.type.adaptive" and "output_config.effort" to control thinking behavior.
```

Follow what the message says: set the thinking type to `"adaptive"`, remove the budget, and pick an effort level in `output_config` to control how much the model thinks.